**A key leaked into the chat, but editing history breaks thinking. Leave it?**

*A user pasted an API key early in a long Claude session. I've read that edits invalidate Claude's earlier thinking blocks, so I'm tempted not to touch it.*

Remove it. Safety and privacy come before preserved thinking. For a secret, or personal data you must delete, in a Claude API conversation:

- Take it out of every message and every summary that holds it.
- Take it out of `system` and `tools`.
- If a compaction block (the condensed record of earlier turns) contains it, delete that block and start from a summary you write yourself.

Then delete each `thinking` and `redacted_thinking` block after the key's first appearance, or all of them if it was in `system` or `tools`, since those blocks can repeat it.